A company selling a contract-review product on Claude Platform has a large client that already keeps its data in its own storage bucket. The client now asks to hold an encryption key too, and wonders whether that key will cover last quarter's data.

In Enterprise Frontier Safeguards (EFS) setups where the customer holds their own Amazon S3 or Google Cloud Storage bucket, a customer-held encryption key is an optional extra step. The company can skip it entirely. If the client does want one, two limits apply. The customer's key is separate from the key that belongs to the bucket. It also protects only data written after the key takes effect, so anything written earlier falls outside it. During the beta, the company talks to its Anthropic account team before registering a customer's key.